**I'm on Claude Code v2.1.331. My server's `/mcp` page does show a Protocol row, but I can't find View skills anywhere. Did I misconfigure something?**

Your version is the thing to fix here. On Claude Code v2.1.331, the `/mcp` page of a connected MCP (Model Context Protocol) server can display the **Protocol** row while the **View skills** option is absent. Update to Claude Code v2.1.332 or later, because some servers don't list their skills to versions older than that.

If skills remain missing once you've updated, check the supported setups, the approval, and the `claude --debug=mcp` log, or ask the server's provider whether it serves skills to Claude Code.